**Two ways a read-only credential blocks a Claude Tag API request**

Touching a read-only Bundle credential and overlapping with one fail differently in the Claude Tag API (beta, Claude Enterprise only). An update or delete aimed at it is refused with `400`, because it is changed in claude.ai; the code is `credential_read_only`. Listing one of its hosts in your own `allowed_hosts` is refused with `409`, and you then take the host out of your request or, in claude.ai, out of the credential that `error.details.credential_id` names. That second code is `credential_host_in_use`.